**Writing a PR description for swapping our Claude agent's loop for the SDK tool runner. What benefits can I honestly claim?**

Claim less code, and don't claim better answers. A Python calendar agent on `claude-opus-5-6` with two tools, `create_calendar_event` and `list_calendar_events`, makes a fair reference point. Asked to check Monday, March 30, 2026 and book a conflict-free one-hour planning session, the hand-written version and the tool runner version show identical output: an existing meeting from 2pm to 3pm and a new session from 10am to 11am.

The differences are in the program. It drops to roughly half the lines, the manual loop disappears, and each tool's schema lives next to its implementation because `@beta_tool` derives it from the function signature. Mention to reviewers that the call, `client.beta.messages.tool_runner()`, is in the `beta` namespace.